**Q: For the network quality level in the Zoom Video SDK for Web, I believe 0 means "unknown" rather than "worst". Can you confirm before I draw signal bars?**

Confirmed. The `network-quality-change` event fires when network quality changes, and its `level` is a number from 0 to 5, where 0 is unknown, 1 is bad and 5 is excellent. A level of 0 therefore shouldn't be displayed as a poor connection.

```typescript
client.on('network-quality-change', (payload: {
  userId: number;
  type: 'uplink' | 'downlink';
  level: number;  // 0-5 (0=unknown, 1=bad, 5=excellent)
}) => {});
```

The payload also includes a numeric `userId` and a `type` of `'uplink'` or `'downlink'`, which gives the direction of the reading. The events reference in the partner-built Zoom plugin for Claude (anthropics/knowledge-work-plugins) documents this scale.